# Two Tokens in One Pod: Audiences on the EKS Path to the Claude API

An EKS pod that talks to both AWS and the Claude API carries two identity tokens, distinguished by their `aud` (audience) claim. IAM roles for service accounts (IRSA) injects the first at `AWS_WEB_IDENTITY_TOKEN_FILE`. Its audience is `sts.amazonaws.com`, and it serves AWS API calls. The second is a dedicated service-account token that you project with the audience `https://api.anthropic.com`. Workload Identity Federation (WIF), the mechanism that exchanges an identity token for a Claude API access token, needs the second one.

The reason lies in the federation rule, which states which tokens may be exchanged. For EKS it checks the Kubernetes `sub` claim together with the audience:

```json
"match": {
  "subject_prefix": "system:serviceaccount:inference:inference-worker",
  "audience": "https://api.anthropic.com"
}
```

In the Anthropic Python SDK, `IdentityTokenFile` names the file to read, and the SDK performs the exchange and later refreshes:

```python
import os

import anthropic
from anthropic import IdentityTokenFile, WorkloadIdentityCredentials

client = anthropic.Anthropic(
    credentials=WorkloadIdentityCredentials(
        identity_token_provider=IdentityTokenFile(
            os.environ["ANTHROPIC_IDENTITY_TOKEN_FILE"]
        ),
        federation_rule_id=os.environ["ANTHROPIC_FEDERATION_RULE_ID"],
        organization_id=os.environ["ANTHROPIC_ORGANIZATION_ID"],
        service_account_id=os.environ["ANTHROPIC_SERVICE_ACCOUNT_ID"],
        workspace_id=os.environ.get("ANTHROPIC_WORKSPACE_ID"),
    ),
)
```

Here `ANTHROPIC_IDENTITY_TOKEN_FILE` points at the dedicated token, for example `/var/run/secrets/anthropic.com/token`.

Presenting a token whose `aud` differs from the rule's is the most frequent EKS-side reason an exchange fails. The caller sees little detail: a `401` `authentication_error` with the message `Authentication failed`. The deny reason appears in the Claude Console on the authentication history page, `platform.claude.com/keys/workload-identity?tab=history`. The remedy is a projection with `audience: https://api.anthropic.com` in place of the IRSA default.